A validator that Hiroshi wrote for his company's internal integrations rejects some resource listings for containing unknown keys, yet lets through others that say nothing about caching. He needs to know which parts of the reply a Model Context Protocol (MCP) server must send.

The MCP 2026-07-28 type `ListResourcesResult`, the result of a `resources/list` request, settles it:

```ts
interface ListResourcesResult {
  _meta?: ResultMetaObject;
  resultType: string;
  nextCursor?: string;
  ttlMs: number;
  cacheScope: "public" | "private";
  resources: Resource[];
  [key: string]: unknown;
}
```

Four fields are required: `resultType`, `ttlMs`, `cacheScope` and the `resources` array. Two are optional, `_meta` and `nextCursor`. The final line allows additional keys of any type. For servers on version 2026-07-28, Hiroshi therefore makes his validator stricter about the four required fields, limits `cacheScope` to its two values, and stops rejecting keys it doesn't recognize.